The `/plan` command, typed with a task in the prompt box of the Claude Code VS Code extension, switches the permission mode to **Plan** and sends the task in one step. **Plan** is the mode for agreeing on an approach before Claude makes changes. This example plans a bug fix, and you replace the text after `/plan` with your own task:

```text
/plan fix the auth bug
```

The two-step alternative is to switch the mode to **Plan** yourself and then send the task.